**Shutting out every MCP server from marketplace and user-installed plugins**

An administrator of Claude Desktop on 3P who wants Code sessions to accept no MCP server from marketplace plugins, or from plugins users install themselves, can set `allowedPluginMcpServers` to an empty list. Adding entries later opens the session only to servers with a matching URL. Local servers from such plugins, the ones that run over stdio, stay excluded whatever entries `allowedPluginMcpServers` contains.